**I've always treated a "check for understanding" as a short quiz. I'm assuming Anthropic's `k12-check-for-understanding` skill gives me something to grade with an answer key?**

No. The `k12-check-for-understanding` skill, from the anthropics/k12-teacher-skills repository, defines a Check for Understanding (CFU) as small on purpose: "a five-minute read of where a class is, not an assessment event." Student responses to a CFU are read for what they reveal and are not scored. For that reason the skill treats a quiz, a test, a practice set, or a bare answer key as a different job from the one it does, which is a 1–3 item math check paired with a teacher guide.